Deshawn, a student cleaning up a coursework project, asks Claude Code to clear out the folder he is working in, and an approval prompt appears before the delete runs. He has also seen a teammate's unattended run refuse a similar delete outright, and he wants to know why the two cases differ.

Claude Code 2.1.330 changed more `rm` commands, the shell command that removes files, to ask for approval when they are aimed at the root, the home folder, a top-level folder or the working folder. Deshawn is at the keyboard, so he gets the question and can answer it. In his teammate's run nobody was there to answer, and in that case such commands are refused.